To save a step, a platform engineer named Rafael gave his agent's shell tool write access to the same folder that its browser uploads from. The agent could then edit a report and submit it to a client portal in one run.

That layout defeats the upload check. With the browser toolset (`browser_toolset_20260801`) in the Anthropic Python SDK, `BetaLocalFilePolicy` checks a `file_upload` path against its `upload_roots`, the directories that uploads may come from. The check runs only once, before the driver (the class that controls the browser) opens the file. Anything that can write to a root could change what sits at that path after the check has passed.

Nothing the model can reach should be able to write to the upload roots. Rafael removes the shell tool's access to `/task/uploads`, stops sharing that filesystem with the model's other tools, and stages files there from his own code.